**My harness reminds Claude to "request independent reads together" after every batch of tool results. The reminders are stacking up. Should I delete the old ones from history?**

Deleting isn't necessary. Use a turn-scoped system message, a kind of mid-conversation system message (a `role: "system"` entry in `messages`) in the Claude Messages API. It renders for a single turn and costs nothing afterward. The model therefore receives only the newest copy of the reminder, while your history keeps every message in place.

This suits any recurring harness nudge sent after tool results, including something like "the user hasn't heard from you in a while." Mid-conversation system messages need a supported model, for example `claude-opus-5-6`.